`rbac_group_id` returns an error in Claude's Usage and Cost Analytics API (beta) when teams aren't available to the organization. `claude_project_id` and project tags carry a different condition: grouping or filtering by either returns `400` except for Claude Enterprise organizations with access to project tags. Keys of a parent organization follow separate rules. A request that includes chat and session tags falls under the project tag rules too.